**We create a tag value per campaign and never clean up. Adding values used to work, and today it returns a `400`. I assumed these lists were unlimited.**

They aren't. In Claude's project tags (beta), a tag key's list has a limit on active values. Look at `error.details.error_code` in the Admin API response: if it reads `too_many_listed_tag_values`, the list has reached that limit. Because the limit counts active values, archiving is the remedy, and an owner can archive values in claude.ai. Finished campaigns are natural candidates. Choose with care: on a key that takes only listed values, a request with an archived value fails with `tag_value_not_on_list` until an owner restores that value.